**If I pick "API key" for a Claude custom connector, each person types in their own key, right?**

No. With the **API key** sign-in option, you enter one key when you add the custom connector (Claude's link to a remote Model Context Protocol server by its URL), and everyone who uses that connector shares it. Claude stores the key as the connector's credential.

Some forms of the **Add custom connector** dialog don't offer **API key** as a choice. In that case, choose **No sign-in** and add the key under **Request headers**, which are fixed headers that Claude sends on every request to the server. If people need to sign in with their own accounts, use OAuth instead of a shared key.